Fin is the AI agent for customer support built by Intercom, a customer service platform, and powered by Claude. In the Claude customer case study on Intercom, the company's next frontier for Fin was described as enabling it to handle complex tasks autonomously. The two examples given were processing refunds and managing account changes. The case study presented this autonomy as a direction Intercom was working toward with Claude, part of its effort to reimagine the partnership between AI and human support teams.